Chloe, a paralegal piloting Claude Desktop on 3P, picks her work account in the operating system's account picker and gets an error instead of a chat window. She sends the help desk a screenshot showing `AADSTS7000218`.

The picker is the OS identity broker, the built-in Microsoft Entra sign-in component: Web Account Manager on Windows, and Intune Company Portal with the Microsoft Enterprise SSO plug-in on macOS. This error points to the Entra app registration that the feature signs in against, where **Allow public client flows** is set to No. Brokered token requests carry no client secret, so Entra ID needs that setting on. An administrator opens the registration, goes to **Authentication**, and sets **Allow public client flows** to **Yes**. The control is on the **Settings** tab under **Web and SPA settings**, or under **Advanced settings** in older versions of the portal.